`/tunnel-client doctor` runs the connection checks for a Claude Enterprise MCP tunnel client. On Docker Compose, call it from the install's deployment directory, with the config at `/etc/tunnel-client/config.yaml`:

```bash
docker compose exec tunnel-client /tunnel-client doctor --config /etc/tunnel-client/config.yaml
```

Use it when the client never connects, and fix whichever check fails. If the container isn't running, get the error from `docker compose logs tunnel-client` and look it up among the tunnel client errors.